A recruiter named Tamsin had a thread in her Cowork project write an interview guide as a Google Doc. The document isn't a file in her project's folders, and she wasn't sure where to find it a week later.

Her firm deploys Claude Desktop with its own model provider and has turned on the project coordinator. Under those conditions, when a thread makes or changes a document that lives elsewhere, such as a Google Doc, she gets a card with a link to it.

The document is also listed under **Context** on the project's page. Tamsin can follow the card's link, or look under **Context** without scrolling back to the card.